An older build of a board-game shop's restocking assistant is pinned to Claude Opus 4.5. The owner's developer has hand-written a loop that merges supplier price checks before showing them to the model, and would drop it if Claude could write such loops itself without a forced model upgrade.

Programmatic tool calling replaces that workaround. Claude writes code that calls the price tool inside a code execution container, through the Messages API with code execution tool version `code_execution_20260120` or later.

Claude Opus 4.5 (`claude-opus-4-5-20251101`) qualifies, and it is the lowest Opus version listed for the feature. The full Opus set is 5.6, 5.5, 5, 4.8, 4.7, 4.6 and 4.5. Every one of the seven is listed on the Claude API, Claude Platform on AWS, Claude Models on Google Cloud (Anthropic managed) and Microsoft Foundry (hosted on Anthropic).